**Q: Am I right that the pia-generation skill can point toward doing an assessment even when no law strictly demands one?**

Yes. Beyond statutory mandates, the pia-generation skill in Anthropic's claude-for-legal privacy-legal plugin lists five strong indicators that a Privacy Impact Assessment (PIA) is worth doing even if it is not strictly mandatory:

1. New technology, or a novel use of existing technology
2. Children's data
3. Combining datasets that weren't collected together
4. Data that could enable discrimination
5. Processing that users wouldn't expect

These are not assumed to be purely optional. The skill also tells Claude to research whether any of them independently triggers a mandatory assessment under the applicable regime.